The Enterprise Frontier Safeguards (EFS, in beta) application covers a product used by people outside the company as long as it is not a promptable offering. A promptable offering is one where outside users prompt the model and get open-ended responses. For a covered product of this kind, EFS setup uses one user profile for the whole application.